A freelance copywriter has been added to a client's ClickFunnels team and would like Claude's help drafting email campaigns there. Before trying, she needs to know whether any login will do or whether her role on the team matters.

Her role does matter. Connecting the ClickFunnels connector to Claude requires a ClickFunnels account with team admin access. The copywriter should check whether her account has that level of access on the client's team, because an account without it does not meet the requirement. Someone who has team admin access can make the connection, which uses OAuth and includes choosing the workspaces Claude can access and the read/write permissions for each category.